To start working on the agent skills that come with Claude for Teachers, a developer has no prerequisites to meet and one command to run:

```
git clone https://github.com/anthropics/k12-teacher-skills
```

Cloning is the whole development setup given in the contributing guide, CONTRIBUTING.md, of the GitHub repository that holds those skills and their evaluation framework, anthropics/k12-teacher-skills.